A key that declares `alg` as `ES256` cannot back a client assertion signed with `RS256` in the Claude Platform OAuth beta, since a declared algorithm must be the one that signed the JWT. The assertion's header points to a key, and that key must be in your JSON Web Key Set (JWKS). Every other signing key in the set needs an identifier as well, or none of the set can be used. The identifier is the key ID, `kid`.